**Incident review: two thinking surprises in a multiple-choice service on the Claude API**

*Background.* The service sent questions to Claude Opus 4.5 (`claude-opus-4-5-20251101`) with a prefill, meaning a final `assistant` message that Claude continues. The prefill was `The answer is (`, and `max_tokens` was `1` because only a letter followed.

*First surprise.* For harder questions, an engineer built a variant that kept the prefill and set `thinking.type` to `enabled` to get extended thinking. No error came back, and no `thinking` block did either. This is the expected behavior on Claude 4.5 and earlier models: a prefill alongside extended thinking is accepted, but the API treats thinking as off.

*Second surprise.* The team then drafted a move to Claude Fable 5.2 (`claude-fable-5-2`), which returns a 400 error for a prefill. The draft removed the `assistant` message but left `max_tokens` at `1`. A reviewer stopped it. Thinking is always on for Claude Fable 5.2, and on models where thinking is always on or on by default, thinking tokens are counted toward `max_tokens`. A limit sized for one letter doesn't cover the whole response.

*Corrected procedure.*

- Switch the model and delete the `assistant` message, leaving the `user` question last.
- Request just the answer's letter in the system prompt, the request's `system` field.
- Raise `max_tokens` so that the complete response fits.
- Take the letter from the response's `text` block.
- Delete the code that glued the result to `The answer is (`, since that text is no longer sent.